Amara organizes online lectures for a museum, and several regular attendees have asked to read the speaker's words on screen as the talk happens. Her developer needs to know which calls produce that text.

The answer in the Zoom Video SDK for Web is `LiveTranscriptionClient`, documented in the API reference of the Zoom plugin's video-sdk skill in anthropics/knowledge-work-plugins. `startLiveTranscription()` starts transcription and `stopLiveTranscription()` stops it. `enableReceivingCaption(enable)` turns captions on or off, while `setSpokenLanguage(language)` sets the spoken language. All four return `ExecutedResult`.

Three transcription events feed the interface. Each received caption comes through `caption-message` as a `LiveTranscriptionMessage`. The `caption-status` event reports caption status with the payload `{autoCaption, lang?, ...}`, and `caption-enable` passes a `boolean` when captions are enabled or disabled. With `client` as the `VideoClient`, a subscription looks like this:

```typescript
client.on('caption-enable', (enabled) => console.log(enabled));
```